An import job that loads Claude costs into a construction company's ledger rejects two kinds of rows. One has no cost code, although the site manager concerned labels all her work. The other has a code beginning with `anthropic:unknown`, which matches nothing in the company's list.

Both are cases to plan for in Usage and Cost Analytics API reports with chat and session tags, the labels on chats and Claude Code and Cowork sessions outside claude.ai projects. Some cost has no tag value even for a member who tags all their work, so an empty value doesn't prove that someone forgot. A value that starts with `anthropic:unknown` isn't one of the tag's values, so it shouldn't be treated as a real cost code. The job can route both kinds of rows to a separate ledger line. These reports are in beta for eligible Claude Enterprise organizations.